Fatima reaches the MCP Inspector (v2) through an internal hostname on her team's private network, and even the start page comes back `403`. Opening it by IP address works.

The cause is the backend's `Host` header allow-list, which runs before every route, `GET /` included. A request is answered with `403` unless its `Host` is one of these:

- a loopback name
- an IP literal
- the bind host
- a hostname from `ALLOWED_ORIGINS`
- an entry of `MCP_INSPECTOR_ALLOWED_HOSTS`

Her IP request passes as an IP literal; her hostname matches none of them. Adding that hostname to `MCP_INSPECTOR_ALLOWED_HOSTS` fixes it. The check exists so that a DNS-rebinding page can't load the Inspector's page and read the API token embedded in it.